**Sorry if this is basic. A teammate handed me her personal Claude API key for a shared demo app before she transferred to another company. Will the app keep running after she's removed from our org?**

No. A personal API key stops working when the user it belongs to is removed from the organization, so the demo app will lose access at that point. Move the app to a key type that survives her removal. Workspace API keys continue to work after a user is removed, except in the Claude Code workspace, where each key is bound to the member who created it. Service account keys also continue to work, unless their service account is archived. Create the replacement in the Claude Console, as the Admin API can't create API keys.